**What the authorization server allows for workload authorization grants**

The authorization server is the service that protects an MCP server and accepts grants in exchange for access tokens. With workload authorization grants, a beta feature of self-hosted Claude Managed Agents, it has to allow the ID of the agent. It also has to allow the ID of each subagent that calls the MCP server. The permission is given for that particular MCP server and for the scope in use.